**Reference files, data and documentation in a Skill**

Reference files, data and documentation are supporting material stored in an Agent Skill's directory. None of it consumes context tokens until Claude actually reads it. An author is therefore free to include complete API docs, extensive examples and large datasets. The condition matters: the exemption lasts while a file sits unread, and it ends when Claude accesses the file and brings it into context.